**Can I see when Anthropic uses the roles I made for our S3 bucket in Enterprise Frontier Safeguards?**

Yes. With customer-owned storage on Amazon S3, Enterprise Frontier Safeguards (EFS, in beta) keeps a workspace's data in a bucket in your own cloud account, and Anthropic gets access through roles that you create there. Every time Anthropic assumes one of those roles, your account's logs record it. AWS CloudTrail is the place to look for Anthropic's calls. The record is in your own account's logs, alongside the bucket, the encryption key, and the roles that you set up.